**What if I leave the broken stack alone and launch a second one for the same bucket?**

*Anthropic lost access to our S3 bucket for Enterprise Frontier Safeguards (EFS). We deployed with CloudFormation, and a parallel stack feels harmless.*

Skip that idea. For a customer-owned Amazon S3 bucket in EFS (beta) that was set up with CloudFormation, three moves are off the table: deleting the stack, updating the stack, and creating a second stack for the bucket. Contact your Anthropic account team at once instead.

The goal after any loss of access is to get the IAM roles back exactly as they were. How you do it depends on what created them: CloudFormation, Terraform, or your own tooling. Advice from a Terraform user to just rerun the deployment doesn't apply to your stack.